**Rotate secret** and **Generate secret** are two labels for one button, located under **Request signing** in the Inference hooks settings for Claude Enterprise. It manages the signing secret with which requests to your AI security server are signed. An organization with no secret sees **Generate secret**, which creates the first one. Once a secret exists, **Rotate secret** replaces it. Rotation reveals the new secret a single time, and the old one cannot be retrieved afterward.